A 401 Unauthorized from an MCP server does not always say where the OAuth 2.0 protected resource metadata is: the WWW-Authenticate header may be missing, or it may lack the `resource_metadata` parameter. In both cases the client probes the server with `GET /.well-known/oauth-protected-resource`. If that probe turns up nothing, two options remain, aborting or proceeding with pre-configured values. This probing fallback was specified in Model Context Protocol proposal SEP-985 of 2025-07-16, now a Final record that does not reflect later protocol changes.